**The Managed Agents additions in `ant` CLI 1.14.0**

*Question:* We use Managed Agents heavily through `ant`. I want event deltas streamed, reverse paging through results, and webhook events for agents and deployments. Is that several upgrades or one?

*Answer:* One release covers all of it. Version 1.14.0 of Anthropic's `ant` CLI (anthropics/anthropic-cli), released on 2026-06-30, added API support for five Managed Agents features: event delta streaming, agent overrides, reverse pagination, vault credential injection scoping, and agent and deployment webhook events. Your three requests are on that list, and agent overrides and vault credential injection scoping come with them. Watch the number when you pin it, since 1.13.0 carries the same date and precedes these additions.